CLAUDE.md files let an organization standardize how Claude Code works, and they can be placed at two levels. Deployed to system directories, they carry company-wide standards. Created for a specific repository, they hold that project's architecture and contribution guidelines. Claude Code references these files automatically, according to Anthropic's Claude Code for Enterprise page.